A travel booking assistant on Claude Fable 5.2 returns its final itinerary as JSON and can call functions for flights, hotels and car rentals. To keep requests small, the developer includes only the functions that seem relevant to each message. The JSON format never changes, yet slow responses keep appearing when a new combination goes out.

The request combines structured outputs, which constrain the response to a JSON schema, with tool use. On Claude Mythos Preview and every model numbered 5.5 or lower, the Claude API compiles the schema into a cached grammar. When both features appear in one request, changing the set of tools invalidates that cache, even with an identical output schema.

Sending the same three tools on every request avoids this invalidation. If the set must change, the developer should expect additional compilation latency after the change.